**Briefing: how Abo Fles tracks open work and closes a session**

Abo Fles, a plugin in the Claude marketplace that picks the model and effort for subagents, includes a work memo. Two of its commands involve that memo, according to its listing.

**Next step.** The `/guide` command answers the question of what to do next with one prioritised line. It draws on the ledger, the memo and the context size. Matters it covers include an open FAIL (reviewers in Abo Fles return PASS or FAIL), an unasked question, owner decisions and open items, escalation, old saved items and background agents.

**Before an archive.** The `/close` command runs a close check. It writes Now and memory, then runs the evidence inventory:

```
memo.py close-check
```

It then lets the close agent judge the `Close:` rules and the chat's decisions. That agent is `abofles-close`, whose topic is Close Check. It judges each `Close:` rule, and it judges every decision or standing rule said in chat against the memo.

**Event entries.** The listing also names six entries, five of them with a note on when they run. `PreCompact` runs before a conversation is compacted and `PostCompact` runs afterwards. Around tool use, `PreToolUse` runs before a tool call, `PostToolUse` runs after one, and `PostToolUseFailure` runs after a tool call fails. The sixth entry, `PermissionDenied`, appears by name only.